**Q: I've always treated workspaces as recyclable. We have an idle one tied to Customer A, and Customer B signs next week. Any harm in handing it over?**

Yes, real harm. On Claude Platform, setting `user_profile_id` to a customer's user profile ID in the Admin API create-workspace request links that Enterprise Frontier Safeguards (EFS) workspace to the customer for good. You can't change the customer or remove the link.

If Customer B's traffic ran through Customer A's workspace and user profile, B's safety data would go to A's bucket and A's key. Never reuse either one for another customer. Onboard Customer B with their own approved user profile, register B's bucket with that profile, and create a new workspace whose `user_profile_id` is B's.